**A run that stays paused after the cap is lifted**

Workflow runs in Claude Managed Agents stop making progress when their session hits its spending limit, and they pick up again when that limit is raised or removed. One group doesn't resume that way: runs that an interrupt also paused. The limit covers the session's spend with runs included, and it's called the session budget. Its amount is expressed in cents ("500" equals $5). Choose it at session creation, because adding one later isn't possible. Dynamic workflows are in beta, under the `multiagent_20261001` type that's missing on Amazon Bedrock.